**Testing a login screen without your own account**

Marcus is debugging the sign-in flow of his chess app. The quickest route seems to be typing his personal credentials into the simulated phone that Claude is testing on.

He shouldn't. When Claude has access to a device in Claude Code Desktop's iOS Simulator pane, it can receive screenshots of that device and app debugging data, such as the text of the elements on screen. The screenshots are sent to Anthropic and kept under his normal conversation retention settings. For that reason, don't sign in to real accounts on a device Claude uses.

The iOS Simulator pane is in public beta on macOS. It's available on Pro, Max, Ultra, Team, and Enterprise plans, but not in HIPAA-configured Enterprise organizations or with a third-party provider.